An application that displays citations from the Claude Messages API needs to know which part of a multi-block search result supports a statement. A search result here means a `search_result` block, developer-supplied content whose `content` array lists text blocks. The citation carries the exact text of the covered blocks in `cited_text`, and it gives their position in the array as a range. That range is expressed by `start_block_index` and `end_block_index` on the `search_result_location` object, which appears when citations are enabled.